**Creating the environment without the inline `--config` command**

Users of the old `cma-mcp` example in claude-cookbooks had an inline `--config` command for setting up the sandboxed environment that Claude Managed Agents runs agents in. That command no longer exists in the claude-quickstarts version of the Managed Agents MCP server. Setup now involves a command-line tool and a file: the `ant` CLI creates the environment, and its definition is kept in `environment.yaml`.